**Three inputs to the endpoint, one already filled in**

The address that a beta SDK client calls on Claude Models on Google Cloud (Anthropic managed) is assembled by the client itself, and writing it by hand in SDK code is a mistake. It depends on three values: project ID, workspace ID and location. The developer's attention goes to the first two. The third arrives with the default `global`, which is the value to keep, so nothing needs assigning to `ANTHROPIC_GOOGLE_CLOUD_LOCATION`.